**Q: I'd like a little logo to show up in the client's interface. How does MCP describe an icon, and what's the minimum I must provide?**

The minimum is a `src` string. The Model Context Protocol (MCP) 2026-07-28 schema defines `Icon` as an optionally-sized icon that can be displayed in a user interface:

```ts
interface Icon {
  src: string;
  mimeType?: string;
  sizes?: string[];
  theme?: "light" | "dark";
}
```

`src` is a URI pointing to the icon resource and is the only required field. The three optional fields refine it: `mimeType` overrides a missing or generic MIME type, `sizes` lists the sizes at which the icon can be used, and `theme` says whether it is designed for a light or a dark background.